**I'm new to MCP and I learn best from examples. Do the SDK tiers say anything about how good the docs have to be?**

They do, and for an example-driven learner Tier 1 makes the stronger promise. SEP-1730, the Model Context Protocol (MCP) proposal created on 2025-10-29, requires a Tier 1 ("fully supported") SDK to have comprehensive documentation with examples for all features. A Tier 2 SDK, one that is still working toward full protocol support, only needs basic documentation that covers the core features, so less central features may not be written up.

One documentation item is shared: Tier 1 and Tier 2 SDKs alike must publish a dependency update policy.